Two kinds of input make a non-Claude token estimate especially poor: program code and text in languages other than English. On these, the estimate falls short of Claude's real token count by much more than the roughly 15-20% seen on typical text. This pattern describes `tiktoken`, OpenAI's tokenizer, which should not be used for Claude at all. A code review tool or a translation app built on Claude gets accurate numbers from `POST /v1/messages/count_tokens`, the Claude API's counting endpoint, called with its inference model ID.